Grace draws Zoom video herself in a Windows app for a virtual art gallery tour. Her color math is finished, and she wants to know how to lay the values out in memory before display.

The Zoom plugin's Windows Video SDK page shows two final steps after converting YUV420 frames from the Zoom Video SDK to RGB. Each channel is first clamped to the range [0, 255]. The example then stores three bytes per pixel in BGR order, meaning blue, green, red, which it labels the Windows format. Below, `yIndex` is the pixel's position, `y * width + x`:

```cpp
R = (R < 0) ? 0 : (R > 255) ? 255 : R;
G = (G < 0) ? 0 : (G > 255) ? 255 : G;
B = (B < 0) ? 0 : (B > 255) ? 255 : B;

rgbBuffer[yIndex * 3 + 0] = (unsigned char)B;
rgbBuffer[yIndex * 3 + 1] = (unsigned char)G;
rgbBuffer[yIndex * 3 + 2] = (unsigned char)R;
```

Although the buffer is named `rgbBuffer`, blue is written first.